Blocking an action in Claude Code calls for permissions or hooks, with one caution: a permission rule for Bash or PowerShell is not a security boundary, since a differently written form of the same command can slip past it. Informing Claude's decisions is a separate job. Build commands, file placement and project conventions, the things a new teammate would need to hear, belong in `CLAUDE.md`.